An operations director is planning which AI tools to give to which groups, since her business staff want to automate routine processes and her developers need to learn unfamiliar code quickly. Thomson Reuters shows one way the uses divide, as described in Anthropic's July 8, 2026 article. Product, operations and business teams across the company use Claude Cowork for process automation and light prototyping. Employees use Claude Code to get up to speed on code bases and to build long-running agents. CTO Joel Hron uses both himself. He said Claude Code has let him "be far more technical again," catching up on a codebase he has not touched in months within minutes instead of a day. He turns to Claude Cowork to take on the perspective of a CFO or strategy officer and pressure-test ideas.